**Archive Session (Claude Managed Agents, beta)**

Archive Session is the endpoint in the Claude API's Managed Agents beta that archives one Managed Agents session. It uses the HTTP method POST, and its path is `/v1/sessions/{session_id}/archive`. The endpoint has a single path parameter, `session_id`, a string that identifies which session to archive. A session ID looks like `sesn_011CZkZAtmR3yMPDzynEDxu7`.

```
POST /v1/sessions/{session_id}/archive
```